Every time Marcus, a plant geneticist, opens a new AI conversation, he pastes in the same paragraph about his project. On Fridays he skims journal alerts by hand, and when a new model is announced he has no way to tell whether it would help him.

AI Fluency for Scientists, a beta course on Claude Academy, has learners build three things that match these three chores:

- A workspace where Claude already knows their research, so they stop explaining it.
- An agent that finds the new papers in their field and reports to them every week.
- A five-task benchmark that shows whether a new model is better at their work.

Marcus would build these over 40 lessons of 2 to 7 minutes each, most of them hands-on exercises in Claude.